Marina staff log berth requests in a Java app whose fields change by season, so no fixed class exists for Claude's answer. The developer needs to pull the result out and walk it as a generic tree. His request uses structured outputs with a raw JSON schema: `createParams` is a `MessageCreateParams` built with `Model.CLAUDE_OPUS_5_6` and an `OutputConfig` holding the schema. The Claude API returns the JSON in a text content block. With the Claude Java SDK, he streams the response's content, flattens it to text blocks, takes the first and reads its text. Jackson's `readTree` turns that string into a `JsonNode`.

```java
import com.fasterxml.jackson.databind.JsonNode;
import com.fasterxml.jackson.databind.ObjectMapper;

AnthropicClient client = AnthropicOkHttpClient.fromEnv();

String json = client.messages().create(createParams).content().stream()
    .flatMap(contentBlock -> contentBlock.text().stream())
    .findFirst()
    .orElseThrow()
    .text();

JsonNode berthRequest = new ObjectMapper().readTree(json);
IO.println(berthRequest);
```

`orElseThrow()` raises an exception if the response contains no text block.